Vaadin, a plugin in the Claude marketplace for building Vaadin applications, comes with a group of skills. Its listing names skills for project setup, Aura theming, visual design, form layouts and browserless UI tests, among others. Taken together, these five areas run from starting a project, through its theme, appearance and forms, to testing the user interface without a browser.